A tutoring platform on the Claude API used to paste shared class notes into the first message of each session. A cleanup release removed the pasted notes everywhere, and students resuming older sessions began hitting 400 errors.

Preserved thinking explains this. When a `thinking` block is replayed, the API checks that the conversation before it is unchanged. Taking a file or stored memory out of a running conversation's opening message, or out of `system`, is an edit that invalidates all of that conversation's earlier thinking. On the Claude API this was observed as a 400 with `prefix_mismatch_behavior` set to `"error"`.

For notes that others can edit and the student would not expect Claude to trust, new sessions should use a `tool_result` block from the start. Running sessions can keep their opening message and `system` as last sent, or move the text and delete all earlier `thinking` and `redacted_thinking` blocks once.